**Can I keep a fallback role for GitHub Actions callers that match nothing?** *I'd like `default_role` as a safety net on our self-hosted Claude Managed Agents server, plus maybe a wildcard so I don't list every value.*

Neither is safe here. GitHub Actions, like Google, uses one `issuer_url` for all customers, and with such a provider your `roles` entries are the only thing keeping outsiders out. Leave `default_role` unset. Point `groups_claim` at a claim whose values belong only to your callers, then list each value in quotes as a `group`, with no `*` or `?`:

```yaml
groups_claim: repository_owner_id
roles:
  - group: "1234567"
    role: user
```

The number is a placeholder for your own value. Remove every other `roles` entry from that issuer entry, including any left over from a sample.